A communications officer at a museum has enabled several reusable task recipes for Claude, and she keeps a sticky note of their names beside her monitor. She worries that if she forgets to mention one while drafting in Word, it will go unused.

Those recipes are Skills, and the Claude for M365 add-ins (Excel, PowerPoint, Word, and Outlook) offer two ways to use them. Claude applies relevant Skills automatically based on what she is doing. When she wants a particular one, she can also invoke it directly by typing `/` in the sidebar and selecting it from the list for the current app.

Skills enabled in Claude settings are available when she signs in directly with her Claude account. Through a third-party platform they aren't, though built-in, admin-provided, and uploaded skills are.